**`SubagentStart` and related fields in Claude Code 2.0.42 and 2.0.43**

`SubagentStart` is a hook event added in Claude Code 2.0.43. The release brought three fields with it: `permissionMode` for custom agents, a skills frontmatter field that declares skills to auto-load for subagents, and `tool_use_id` on the `PreToolUseHookInput` and `PostToolUseHookInput` types. One version earlier, 2.0.42 had added the `agent_id` and `agent_transcript_path` fields to `SubagentStop` hooks.